Querying 60+ scientific databases without having to learn each of them is one thing a researcher can do through Claude Science, Anthropic's beta research product, which reads literature too and can link to domain-specific open models. For hands-on analysis in fields such as cheminformatics, structural biology, proteomics, single-cell work and genomics, the skills and tools come from its life sciences plugin.